**Seeing, doing and reasoning on the Claude Platform**

What Claude is able to see in an application is bounded by the context window. What it is able to do there is settled by the tools and permissions that it has. A developer on the Claude Platform who wants Claude to have more reach turns to tool use. When the need is for Claude to reason its way through a hard problem, the feature that fits is extended thinking.